**Q: With Claude via AWS AI Factories, where do the prompts and responses actually go? Am I right that they stay in the customer's own data center?**

Yes, by default. With Claude via AWS AI Factories, which Anthropic announced at AWS re:Invent, inference (the running of the model on a prompt) happens entirely in the customer's own data center, so prompts and outputs stay on premises by default.

Anthropic illustrated this with a hypothetical bank operating in a country where regulations require account records to remain in its own data centers. That bank could work with Claude on critical tasks such as fraud prevention or anti-money laundering investigations that need to correlate sensitive financial activity across millions of transactions.